**Awkward discovery: I ran my current Claude setup on our eval before starting a latency search, and it doesn't even meet our own quality bar. What do I compare the speed changes against now?**

You need a new baseline first. In a measured latency search, which weighs many changes on an eval, the baseline is normally the current setup, and it appears in every pass. When that setup fails the quality bar, the first job becomes finding a configuration, meaning a combination of model, effort and thinking, that does clear the bar. From that point on, the passing configuration serves as the baseline for the rest of the search.